A QA engineer's Claude Code mod opens a results pane from a timer when nightly checks finish, and people in narrow terminals never learn the results exist. He needs to detect when the pane didn't show and tell them another way.

`$.ui.open` reports this. It resolves to `{ isPlaced: true }` when the pane appears. If the pane is waiting for a wider terminal, `isPlaced` is `false` and `reason` holds a string explaining why. The waiting pane shows up once the user opens it or widens the terminal.

For a lighter announcement, `$.ui.toast` displays a toast notification with no pane:

```javascript
const opened = await $.ui.open({ id: 'results' })
if (!opened.isPlaced) $.ui.toast('Nightly results are ready')
```